Jonas, a freelance web developer, spent a month working for an agency under its company login. That login has now lapsed, his coding assistant won't start, and he wants to carry on with his personal projects under his own account.

The agency manages Claude Code from the Enterprise Admin Console, and after an organization sign-in ends, Claude Code refuses to start until the developer acts. One option is to switch accounts. Jonas runs this in his terminal and selects his own account:

```bash
claude auth login
```

That works only if the computer's managed settings, which an administrator deploys to the machine, allow that account. Once Jonas uses his own account, the agency's console settings don't apply to Claude Code on that computer. The same is true if he signs out with `claude auth logout`.